A copywriter at a tea company asks for fresher wording on an ad and worries that its spending might be adjusted along the way. Her colleague asks for a new holiday draft aimed at people another live promotion already reaches. The marketing-campaigns skill of the merchant agent in Anthropic's commerce-agents repository answers both with one rule: stage what was asked for, where staging means holding a change until a person approves it.

A copy refresh carries no budget change, and a budget move carries no new copy, so the copywriter's request touches wording only. A draft that the operator, the staff member making the request, asked for is staged even when a running campaign overlaps its audience. The skill tells Claude to note the overlap in its text, so the colleague gets the holiday draft together with a mention of the shared audience.